**Q: Is the Sales Navigator Guide on the Claude marketplace an official LinkedIn plugin? I assumed LinkedIn published it.**

No, it is not from LinkedIn. The plugin is called Sales Navigator Guide by Khalid Saidi, and its Claude marketplace listing, at claude.com/marketplace/plugins/guide-for-sales-navigator, describes it as an "Independent guide to LinkedIn Sales Navigator" and states plainly: "Not affiliated with LinkedIn." Khalid Saidi is the named author. What the plugin offers is a third party's guide to LinkedIn's Sales Navigator product, written from the author's paraphrased notes on that product's help articles. The listing page has an "Add to Claude" link, which opens in a new tab.